**Built-in skills: `xlsx`, `pptx`, `pdf`, `docx`**

The Claude Skills Cookbook (skills/README.md in anthropics/claude-cookbooks) lists four pre-built skills that come with Claude, each with an ID. Excel (`xlsx`) creates and manipulates workbooks with formulas, charts and formatting. PowerPoint (`pptx`) generates professional presentations with slides, charts and transitions. PDF (`pdf`) creates formatted PDF documents with text, tables and images. Word (`docx`) generates Word documents with rich formatting and structure.